Agent SDK Dev is a plugin on the Claude plugin marketplace, listed under the subtitle "Claude Agent SDK Development Plugin." Its listing describes it as a development kit for building Claude Agent SDK applications, and it supports two languages: TypeScript and Python. The plugin is meant to cover the entire lifecycle of Agent SDK development. That span opens with initial project scaffolding, where the starting project is created, and closes with verification of the application against best practices.